The cowork-plugin-customizer skill in Anthropic's knowledge-work-plugins repository has a search-strategies reference that gives a single query for identifying an organization's chat tool:

```
"Slack" OR "Teams" OR "Discord"
```

Alongside that search, the reference says to look for channel mentions and integration discussions. Chat is one of its six tool-name categories for gathering organizational context while customizing a plugin.